**Q: I'm writing a typed wrapper around the Claude API's Create Service Account call. What comes back?**

`POST /v1/organizations/service_accounts` returns a `ServiceAccount` object with eleven fields:

- `type`: always `"service_account"`
- `id`: string, the tagged ID of the account
- `name`: string, the admin-chosen slug
- `description`: string or null
- `organization_role`: `"admin"` or `"developer"`
- `created_at` and `updated_at`: date-time strings
- `archived_at`: date-time string or null, set when the account is archived
- `created_by_actor_id`, `updated_by_actor_id` and `archived_by_actor_id`: each a string or null, holding the tagged ID of the actor behind that action

Five of them are nullable: `description`, `archived_at` and the three actor ID fields. The object arrives with an HTTP 200 response.